**A new IT lead needs administrative rights in Claude Enterprise**

Granting those rights is a job for claude.ai organization settings. No Admin API call makes someone an owner or membership admin. What code can do is invite the person, or update their role, with one of two values: `user` or `managed`. After the promotion has been made in settings, expect the automation to lose its hold on that account, since API requests cannot change or remove anyone who has an administrative role.